Scale can be plotted against specialization, or product complexity against customer sophistication, when a 2x2 matrix (two axes, four quadrants) is built for the financial services industry. These two common pairings are the ones recorded under Financial Services in the file titled "Frameworks Reference", `references/frameworks.md`, which the competitive-analysis skill of the Market Researcher agent plugin carries in Anthropic's anthropics/financial-services repository.